**`permission_policy` options for MCP and memory tools**

`permission_policy` appears under `tools.mcp_toolset.configs`, `tools.mcp_toolset.default_config` and `tools.memory_toolset_20261030.configs` in `anthropic_beta_bedrock_agent`, the Anthropic Terraform provider's resource for a Managed Agents agent on Amazon Bedrock. In each of these places it accepts three optional attribute objects: `always_allow`, `always_ask` and `auto`. The resource's schema lists no nested fields for any of the three.

```terraform
permission_policy = { always_ask = {} }
```